**Diagnosing `program_error`: two causes, one result**

A workflow run in Claude Managed Agents (dynamic workflows, beta) executes a program the agent wrote, with its agents working in separate session threads. A run that ends with `program_error` can have got there by at least two routes.

**Route 1: a thread ran out of retries.** When a thread's model request is rate limited or the model is overloaded, the thread's own stream can get a `session.error` of type `model_rate_limited_error` or `model_overloaded_error`. While `retry_status.type` is `retrying`, the thread is still working. Once it is `exhausted`, the thread has failed. If the workflow lets that failure end the run, the result is `program_error`, which doesn't name the cause.

**Route 2: the workflow broke a rule.** The server enforces rules on workflows, and not all are published. If it finds after the start that a rule other than a limit is broken, it sends a `workflow_run.error`, and the run can then end with `program_error`.

**Steps**

1. Look for a `workflow_run.error` before the run ended.
2. Read the events of the failed threads, looking for `exhausted`.
3. Ask the agent for the workflow. The client isn't shown the code, the result each thread returned, or the agent's run-management tool calls.

**Look-alikes.** Unpublished limits also produce a `workflow_run.error`, with different outcomes. A workflow that is over such a limit at the start is refused, and no run exists. A run that goes over one later can end with `unknown_error`.